A backend engineer at a property management company is building a service that creates and updates Zoom meetings and pulls reports, with no AI involved. He wants to know which pieces to assemble and in what order. Pattern A, the "API-only deterministic backend," answers this. It appears in the "APIs vs MCP Routing" guide of the partner-built Zoom plugin in Anthropic's knowledge-work-plugins repository and chains three skills:

1. `zoom-oauth` handles app auth and the token lifecycle.
2. `zoom-rest-api` covers the create/read/update/reporting endpoints.
3. `zoom-webhooks` handles async event processing if needed.

The third step is conditional, so he adds it only when his service has to process events asynchronously. The pattern leaves out Zoom MCP, the route for AI-driven tool workflows, because the guide considers Zoom APIs best for deterministic system integrations.